**Troubleshooting: Claude Haiku 4.5 Does Not Think Longer on Hard Requests**

**Symptom.** An application built on Claude Haiku 4.5, such as one adapted from the examples in Claude Academy's "Claude with Amazon Bedrock" course (which use that model), answers easy questions quickly. When a difficult question arrives, the model replies without spending extra effort reasoning about it.

**A common misdiagnosis.** It is tempting to conclude that Haiku cannot reason. That is incorrect. Claude Haiku 4.5 does support reasoning and can think through harder problems.

**Cause.** On Claude Haiku 4.5, that reasoning depends on the developer turning on extended thinking and supplying a token budget, the allowance of tokens for thinking. Haiku will not judge for itself how much reasoning a request deserves. Claude Opus and Claude Sonnet differ from it on exactly this point. Opus, for instance, can respond quickly when a task is simple and take time to work through a problem when it is more complex.

**Fix.**

1. Identify the requests that are harder than usual.
2. Enable extended thinking with a token budget on those Claude Haiku 4.5 requests.
3. Leave the routine real-time requests as they are. Haiku is at its best in user-facing, real-time applications, with extended thinking held back for the hard task that turns up now and then.

**If the application should not have to make this call.** Consider Claude Opus or Claude Sonnet for those requests, since leaving the amount of reasoning to the developer is what sets Haiku apart from them.